# Design note: adding a token-counting step to a Claude application

## Purpose

An application that routes prompts between Claude models by size needs a count of input tokens before each request. Claude Platform's token counting feature supplies that estimate. This note records its data handling status and how the step carries over between platforms.

## Data handling

Two eligibility statements apply to the feature, and both attach to one endpoint, `/v1/messages/count_tokens`.

- **HIPAA readiness:** token counting is eligible.
- **Zero data retention (ZDR):** token counting is eligible, with a condition. Restrictions apply to Covered Models, so ZDR eligibility should not be read as unconditional for every model.

## Portability

The counting step is available on both Google Cloud offerings. Token counting works through the Messages API for all models on the Anthropic managed version of Claude Models on Google Cloud and on the Google managed version. A router that chooses among several models can therefore count against any of them on either offering.

Amazon Bedrock (bedrock-runtime) needs its own handling. Counting there goes through Amazon Bedrock's `CountTokens` API, and model support is limited to Claude Opus 4.6, Claude Opus 4.5, Claude Sonnet 4.6 and Claude Haiku 4.5.

## Operating limits

Token counting is free to use, and it is subject to a requests-per-minute limit set by usage tier. That limit is independent of the one for message creation, so counting a prompt first does not draw down the limits for sending it.